Users keep asking Wei, an open-source maintainer, to let them adjust how his Claude Code plugin behaves in each project. He wants an ordered plan so that he doesn't miss a step.

The plugin-settings skill in the plugin-dev toolkit (anthropics/claude-plugins-official) gives a seven-step workflow for adding settings stored in `.claude/plugin-name.local.md`:

1. Design the settings schema: which fields, types and defaults.
2. Create a template file in the plugin documentation.
3. Add a gitignore entry for `.claude/*.local.md`.
4. Implement settings parsing in hooks/commands.
5. Use the quick-exit pattern, which checks that the file exists and checks the `enabled` field.
6. Document the settings in the plugin README with a template.
7. Remind users that changes require a Claude Code restart.

On the final step, the skill also states that hooks cannot be hot-swapped within a session.